**`BetaTelemetryDestinationTestResponse`**

`BetaTelemetryDestinationTestResponse` is the object returned by the Claude API's beta Test a Telemetry Destination endpoint. It describes the result of one test span sent to a telemetry destination. The object has `type: "telemetry_destination_test"` and a `result` field that says how the test went. A successful test produces this body:

```json
{
  "result": {
    "type": "success"
  },
  "type": "telemetry_destination_test"
}
```